**How a Claude Tag GitHub request runs**

A Claude Tag request about a GitHub repository is an ordinary Slack message addressed to `@Claude`. The user pastes it into the channel or thread where the question already lives. Claude then clones the repository into an isolated workspace, reports progress in that same thread while it works, and posts the final result there too. The repository must be one that an admin granted for the channel.